**What is SciSpace in the Claude marketplace, in a couple of sentences?**

SciSpace is a plugin listed in the Claude marketplace for working with academic literature. It does two things in sequence. First it searches 280M+ research papers, which is the starting point for a literature review. Then it builds an evidence table from the papers it found, meaning a table in which AI columns describe aspects of the studies. The SciSpace listing's summary names four kinds of AI column: methods, results, limitations and datasets.